**Splitting a rollout ticket between two owners**

A grocery co-op is linking its supplier-ordering system to Claude Enterprise. The project lead has one ticket titled "set up the private connection" and two people to share it: one who deploys software and one who runs the network. Neither knows which part is theirs.

The private connection is an MCP tunnel, which lets Claude reach the ordering system's MCP server, and its reference topics divide along the same line. Configuration includes the proxy settings and the chart values; a tunnel is set up with Helm or with Docker Compose. Network requirements concern hostnames, ports and forward proxy settings. The word "proxy" turns up on both sides, so the lead labels the tasks carefully: proxy settings and chart values go to the deployer, while hostnames, ports and forward proxy settings go to the network engineer.